# Decision guide: where each Claude Science desktop app control lives

The Claude Science desktop app has closed, and Claude Science is now in Claude. Access to the standalone app ended on December 16, 2026, or January 8, 2027 for Enterprise. This guide matches each admin task for that app to the place where it's done.

**You want a configuration key applied across the organization.** Deploy each member's config.toml through an MDM (mobile device management) or endpoint tool. Put it at `%USERPROFILE%\.claude-science\config.toml` on Windows and at `~/.claude-science/config.toml` on macOS and Linux. Registry policy keys and a system-level managed-preferences file won't work, since the app doesn't read them. No operating system has a native MDM configuration channel for it, and the per-member file is the supported approach.

**You want one sandbox network allowlist or one package mirror for everybody.** Open **Organization settings** > **Claude Science**. Both can be set there once for every member instead of in each config.toml.

**You want to allow the app in Mac security software.** Write the allow-list rule on the Apple Team ID `Q6L2SF6YDW`. That rule covers Claude Science when it opens in a browser tab and when it opens in its own window. It also covers the helper programs, which are signed with identifiers such as `com.anthropic.claudescience.helper`.

**You want to control telemetry.** The app sends Anthropic product-usage telemetry, meaning event counts and timings without conversation content, and the organization's acceptance of Anthropic's commercial terms covers consent. Neither the app nor Organization settings has a switch for it. Turn it off on the device, with `disable_telemetry = true` at the top of config.toml above the first line in square brackets, or with the `DO_NOT_TRACK` environment variable set where the app reads it at launch.